**Q: I'm new to the Anthropic Go SDK and keep hearing about compaction. Is it supported in Go, and can I use it with the tool runner?**

Both are supported, starting from two releases in September 2026. Version 1.73.0 of anthropic-sdk-go, released 2026-09-15, added the `compaction` parameter and signed compaction blocks, and both were marked beta in that release. Version 1.74.0, released 2026-09-18, added a method named `CompactBeforeNextTurn()` to the SDK's tool runner.

The version you need depends on which piece you use. The beta parameter and signed blocks require at least 1.73.0, while calling `CompactBeforeNextTurn()` on the tool runner requires at least 1.74.0.